One municipal client hosts on Microsoft's cloud, another on Google's, and a third on AWS. The consultancy that builds their shared pothole-report routing agent relies on Claude reasoning about each map lookup before choosing a repair crew, and it must confirm that this works in all three deployments.

The capability is interleaved thinking, which is thinking between tool calls. Its availability is stable on each of these platforms:

- Claude API
- Amazon Bedrock
- Amazon Bedrock (bedrock-runtime)
- Claude Platform on AWS
- Claude Models on Google Cloud (Anthropic managed)
- Claude Models on Google Cloud (Google managed)
- Microsoft Foundry

The exception depends on the model and is the same everywhere. Claude Opus 4.5 and Claude Haiku 4.5 interleave only with the deprecated extended thinking and the beta, whose header is `interleaved-thinking-2025-05-14`. A deployment that uses either model needs both.